**Someone told me a Word .docx file is really a ZIP with XML inside. Is that right, and where does the content live?**

That's right. The docx skill, an example in Anthropic's November 19, 2025 guide "How to create Skills," describes a .docx file as essentially a ZIP archive containing XML files and other resources that can be read or edited. It points Claude to three key locations. The main document contents are in `word/document.xml`. Comments referenced in document.xml are stored in `word/comments.xml`. Embedded images and media files go in `word/media/`. Tracked changes appear in the XML as tags, with `<w:ins>` marking insertions and `<w:del>` marking deletions.